A 400 `invalid_request_error` with the message "prompt is too long" is what the Claude API returns when a request's input, taken alone, already exceeds the model's context window. The context window is the total text the model can reference while responding, including the response itself. This error applies on every Claude model, regardless of version.